**A failed probe with no error response**

Fatima's monitoring script crashes while printing the HTTP status code of a failed MCP login test. The test clearly failed at some step, yet no server reply is there to print.

Her script parses the result of `mcp_oauth_validate`, the Claude API beta endpoint that probes an MCP OAuth credential in a vault against its MCP server. In that result, `mcp_probe` describes the step that failed, and `mcp_probe.http_response` is the HTTP error response the MCP server sent. The field is `null` when the server returned no response for the failing step, for example after a timeout, a DNS failure or a TLS failure.

Fatima adds a null check before reading `status_code`. When `http_response` is `null`, her script reports `mcp_probe.method`, the MCP method that failed, and notes that no error response came back.